The repository that a game programmer works in mixes many kinds of files: scripts, configuration, documentation and source code. Before adding a language plugin to Claude Code, she wants to know which of those files it will actually cover.

For csharp-lsp, the C# language server plugin for Claude Code in Anthropic's claude-plugins-official repository, the answer is short. Its README lists one supported extension, `.cs`. The plugin provides code intelligence and diagnostics for C#, so the files it concerns are the ones whose names end in `.cs`. She can check her project by looking for that ending: those files match the supported extension, and no other extension appears in the plugin's list.